**From a handful of hex values to a full Code tab theme**

When you hand-write a Claude Code mod that recolors the Claude Desktop Code tab (v2.1.324 or newer of Claude Code in that tab), a helper can turn a few hex colors into a theme. Its two files live in Claude's plugin-authoring skill, so you have Claude copy them during a local Code tab session. For a mod called `paper`, the request is `copy make-colors.js and make-colors.d.ts from your plugin-authoring skill into ~/.claude/skills/paper/hooks/`. Look in that folder to confirm the pair arrived. The function they provide is `makeColors`.